`409` with `plugin_name_taken`, returned by `POST /v1/organizations/plugins` in the Claude Enterprise Plugins API, reports that the target marketplace already has a plugin of that name. First ask whether an earlier attempt of your own might have created it, and if so, find out whether that upload was stored. The error may carry `details.plugin_id`. Upload a version to that ID only if it is the plugin you meant to update, since someone else might have made it. In any other case, or when the field is absent, change `name` in the manifest and upload again.